**The single-user cause of the loading message**

The "couldn't be loaded" message on the Security posture page in claude.ai sometimes means only that the comments failed to load for you. In that case a reload can end the message, and another member might open the page without it. A different cause is a stored comment that the page cannot load. To help tell the two apart, ask another member who can attest whether the message shows for them.